**Model catalogue for the Console agent builder**

Twenty models, from five families, can power an agent built for Claude Managed Agents in the Claude Console. The table gives their exact identifiers.

| Family | Supported identifiers |
| --- | --- |
| Fable | `claude-fable-5-2`, `claude-fable-5-1`, `claude-fable-5` |
| Mythos | `claude-mythos-5-2`, `claude-mythos-5-1`, `claude-mythos-5`, `claude-mythos-preview` |
| Opus | `claude-opus-5-6`, `claude-opus-5-5`, `claude-opus-5`, `claude-opus-4-8`, `claude-opus-4-7`, `claude-opus-4-6`, `claude-opus-4-5-20251101` |
| Sonnet | `claude-sonnet-5-6`, `claude-sonnet-5-5`, `claude-sonnet-5`, `claude-sonnet-4-6` |
| Haiku | `claude-haiku-5-5`, `claude-haiku-4-5-20251001` |

**Reading the identifiers.** Only two entries end in a date-style suffix, `claude-opus-4-5-20251101` and `claude-haiku-4-5-20251001`. One entry, `claude-mythos-preview`, has a word where the others have a version number. Sonnet has a single model from the 4 series on the list, `claude-sonnet-4-6`.

**Where the choice is made.** The visual builder, found at https://platform.claude.com/workspaces/default/agents/create/, lets a developer adjust an agent's configuration interactively before any code is written. It presents an agent definition in four groups of fields. The model is picked in the group called Model and system prompt, which also offers a full-width editor for the prompt. MCP servers, Tools and Skills are the other three groups.

**What the choice leaves unchanged.** No model on the list takes the builder out of beta: the Console agent builder has beta status on every model. Managed Agents is likewise a beta on both of its platforms, the Claude API and Claude Platform on AWS.